A purchasing coordinator for a bicycle repair chain orders parts from several suppliers and tracks those orders in Zoho Books. She needs to raise new orders, change existing ones when quantities shift, and review what is outstanding, and she is checking whether one integration covers all of it.

Four purchase order tools come with the Zoho Books plugin listed in the Claude marketplace on claude.com:

```
create_purchase_order
update_purchase_order
get_purchase_order
list_purchase_orders
```

Their names map to her tasks: creating an order, updating one, retrieving one, and listing them. The plugin's stated purpose is to connect MCP to Zoho Books for automated billing and finance workflows. Its listing cautions that Anthropic does not control which tools developers make available and cannot verify that they will work as intended or that they won't change.